**Require SSO for Claude** and **Require SSO for Console** are the two toggles that enforce single sign-on (SSO) for Claude Team plans, Enterprise plans and Claude Console organizations. They appear on the **Organization and access** page under the **Authentication** section. While a toggle is on, users must log in to that product with the "Continue with SSO" option. An administrator can switch either toggle off at any time, and doing so makes SSO optional for all users.